**The OAuth callback page for Claude's Office add-ins**

The callback page on `pivot.claude.ai` is a static page that appears after Google sign-in for Vertex AI or MCP connector authorization in Claude's Office add-ins. It reads two parameters from the URL: `code`, the one-time authorization code, and `state`, the random value the add-in generated. It then shows a Copy button and tells the user to paste the value back into the add-in inside Office. The page has no server-side logic that stores, forwards or exchanges the code.